**Surely I should strip every credential from my preserved-thinking captures, the MCP token in the body too?**

Header credentials and that body token are handled differently. When capturing Claude API requests to diagnose lost reasoning on preserved-thinking models such as Claude Fable 5.1, record the request body and the `anthropic-beta` header and nothing else. `x-api-key` and `Authorization` must never be saved.

An MCP server's `authorization_token` lives inside the body, and on replay it is sent as your harness sent it, because the connector's tools are part of what the preserved-thinking check compares. So it stays in the capture. Record those conversations with a test-scoped token, and rotate the token afterwards.